**The Claude with Amazon Bedrock course only generates three test cases. So three is all I need before I ship my prompt, right?**

Not for production. Three test cases work for initial development, when you are getting a prompt evaluation workflow for Claude set up. A production evaluation needs significantly more examples, and they need greater variety as well as greater number. A test case is an input example that is combined with your prompt and sent to Claude, and the purpose of the dataset is to show how the prompt performs across different scenarios. The Claude Academy course asks Claude for 3 AWS tasks as a starting point and says plainly that a production evaluation would need a larger, more varied set.